An office manager at a veterinary clinic is writing a short how-to note for the staff about changing which model Claude Duet uses. She wants to describe the screen accurately so that coworkers recognize the controls and their labels when they get there.

The image in the Claude changelog entry of December 21, 2026 gives her an example. It showed the Claude Duet settings with two fields, Model set to Opus 5.6 and Effort set to Default. Her note can use those two labels, Model and Effort, and tell staff to look for them in Settings. It should present Opus 5.6 as the value shown in the picture, since the models a person sees depend on their plan and their organization's settings. If the clinic is on a Team plan, choosing is available only when the organization's settings allow it.